A backend engineer at a software vendor must automate the creation and updating of Zoom resources, such as users and meetings, from the company's own servers. He wants to know which Rivet clients fit and which sign-in method they use.

The partner-built Zoom plugin in anthropics/knowledge-work-plugins answers this in its rivet-sdk skill, under the ISV admin automation service scenario; ISV stands for independent software vendor. The scenario uses two Rivet modules, `UsersS2SAuthClient` and `MeetingsS2SAuthClient`, and lists a third, `AccountsS2SAuthClient`, as optional. Authentication is S2S OAuth, meaning server-to-server OAuth, which all three module names reflect.

In this design the work begins when the backend receives an internal request, and Rivet endpoints then wrap the REST calls. The engineer starts with the two listed modules and adds `AccountsS2SAuthClient` only if the service needs it.